**`Remove-Item -Recurse` on the working directory or a parent**

`Remove-Item` with `-Recurse`, when its target is your working directory or one of that directory's parents, is treated by Claude Code like any other command that needs approval. With the PowerShell tool enabled, the permission mode decides what happens:

| Mode | Result |
| :- | :- |
| Modes that ask | Claude Code asks you |
| `auto` | The classifier model reviews it |
| `dontAsk` | Denied |
| `bypassPermissions` | This check is skipped |

This case is tested last, so a target that is a system path or a wildcard is denied earlier in every mode.